**Q: I sent one request with my tool attached and expected a finished answer, but Claude just asked for the tool and stopped. Why isn't a single call enough?**

The model can't run your code, so it has to hand control back to you. On the Claude API, client-executed tools require your application to drive an agentic loop, which is a repeated exchange of requests and results. This covers both user-defined tools and Anthropic-schema tools such as `bash` or `memory`, where Anthropic publishes the schema and you execute.

Each tool call is a round trip with four parts: the model asks, your application executes, your application reports back, and the model continues. Your first response was the asking step. Run the tool, send its output in a `tool_result` block on the next request, and Claude can carry on.